One rule for the whole agent toolset can be declared at agent creation in the Claude Managed Agents beta, with no need to list tools individually. The Python example below creates a claude-opus-5-6 agent whose agent toolset calls all wait for approval:

```python
agent = client.beta.agents.create(
    name="Refactoring Helper",
    model="claude-opus-5-6",
    tools=[{
        "type": "agent_toolset_20260401",
        "default_config": {"permission_policy": {"type": "always_ask"}},
    }],
)
```

The toolset-wide effect comes from placing `permission_policy` inside the `default_config` of the `agent_toolset_20260401` entry.